The Probe result column in the `STACK.md` template of Anthropic's On-Call Kit (anthropics/oncall-kit) records what `oncall-setup` verified for each binding between a capability and a tool, along with what it did not test. The template's placeholder examples show both parts. For `pager` and `flags` they read:

```
{{✅ read last 5 incidents; NOT tested: creating pages}}
{{✅ read flag states + change history; NOT tested: writes (none permitted)}}
```

These are sample values in the template, standing in for a team's own probe results.